# Design note: raising the stream idle timeout for our Claude Code users

**Context.** Our developers reach the model through a Claude apps gateway whose upstream is not `provider: anthropic`. Turns fail after long thinking, and the proxy logs requests of about 12.5 minutes followed by `504` errors. That duration matches an untouched configuration: `CLAUDE_STREAM_IDLE_TIMEOUT_MS` defaults to `300000`, and at that value Claude Code lets a stream run on pings alone for about 12.5 minutes with our kind of upstream.

**Decision.** We will set the variable to `1800000` in a gateway policy, the `gateway.yaml` entry that delivers Claude Code settings. The right value is one that outlasts the longest thinking pause. We have not measured ours, and `1800000` is the starting point for that case.

**Cost we accept.** A longer timeout delays failure when the upstream is stuck. Should the upstream hang while the gateway keeps pinging, Claude Code may go through up to two streams of the full pings-only length before it abandons streaming. At the default that is two streams of about 12.5 minutes. At `1800000` it is two of about 37.5 minutes, or roughly 75 minutes in total.

**Rejected alternative.** Raising only the proxy's timeout is insufficient. Requests sent without streaming would still fail once a reply exceeds Claude Code's own wait, 300 seconds by default.

**Scope.** Our existing policy uses the `cli` key, which covers sessions in the terminal, in IDE extensions, and in the Agent SDK. Claude Desktop's Code tab is outside this note. It depends on a choice between the `cli` and `code` keys, which we will make separately.